**Q: My understanding is that the IP Counsel Plugin in claude-for-legal only produces drafts, and I still have to make the call as the lawyer. Is that right?**

Yes. The README for the plugin (`ip-legal`) says: "Every output is a draft for attorney review — cited, flagged, and gated — not a legal conclusion." It divides the labor in two. The plugin reads the documents, applies your playbook, finds the issues and drafts the memo. A lawyer then reviews that draft, verifies it and decides. So when the plugin hands you a memo on the IP clauses in an agreement, you are holding work product to check, and the conclusion remains yours to reach.